**How to run the Xero quarterly pull in tax-season-organizer**

These steps follow the Connector Query Guide of tax-season-organizer, a skill in Anthropic's small-business plugin (GitHub repository anthropics/knowledge-work-plugins). The guide covers a quarterly mode, built on profit and loss (P&L) figures, and a year-end mode, built on contractor payments for 1099s. This page covers the quarterly mode when Xero is the connected ledger.

1. **Let the country check go first.** The skill's Step 0 checks the country before any connector query is made. The quarterly and year-end modes are both for US federal tax.

2. **Confirm the tool names.** Before the first live run, the guide asks that each Xero tool name in its quarterly instructions be confirmed. Those names are `get_profit_and_loss`, `get_organisation_info` and `get_organisation_financial_year`.

3. **Fill in missing business context.** If the business context has no Country or Currency, Claude is told to read `get_organisation_info` first. That tool returns both values, along with the base currency in which the P&L is stated.

4. **Settle the dates.** `get_organisation_financial_year` returns the organisation's year end. The Xero path was built for a US organisation on a calendar year. Any other year end changes which months "YTD" (year to date) covers, so the skill instructs Claude to resolve the dates once and say which basis the estimate is on.

5. **Pull the report.** Call `get_profit_and_loss` with a range that starts on January 1 and ends on the last day of the most recently completed quarter.

6. **Record three figures.** Total income, total expenses and net profit are captured, the same three that the skill takes from QuickBooks.